**Our LLM gateway wants a token that expires quickly, sent as an HTTP header. Can Claude Code add a header like that to its requests without me hardcoding a value?**

Yes. Claude Code 2.1.341, released on December 9, 2026, added a setting for this called `customHeadersHelper`. Instead of holding a header value, the setting names a command, and that command adds HTTP headers to the model requests Claude Code sends. It was introduced for gateways that need a short-lived token, which matches your setup. Run `claude --version` to check your installed version, since `customHeadersHelper` arrived in 2.1.341.